**New to this. Before I npm install the TypeScript Agent SDK, do I have to set up Claude Code on the machine first?**

Usually you don't. The `@anthropic-ai/claude-agent-sdk` package comes with a native Claude Code binary built for your platform, delivered as an optional dependency. For most installs, adding the TypeScript Agent SDK to your project is enough, and you can skip installing Claude Code on its own.

That holds for most setups and not for all of them. Some installs do still require a separate Claude Code installation. The install note in the Agent SDK quickstart says which ones, so check it to see whether your environment is among the exceptions.